**How to retry Delete project in the Compliance API (new projects experience)**

This procedure applies when a Claude Enterprise organization deletes a claude.ai project in the new projects experience through the Compliance API's Delete project endpoint, and the call does not return 200.

Expect more than one call for a large project. When a project has many sessions, the delete can take several attempts. An error can also arrive partway through: a 429, or a 503 that carries no error code, can be returned after some of the sessions have already been deleted. Those sessions do not come back.

After each call that doesn't return 200, work through these checks in order and stop at the first one that matches.

1. **Look for the `x-should-retry: false` header.** If the response has it, do not send the call again. This check comes first, so it applies even when the status is a 5xx or a 429.
2. **Check for a timeout or a 5xx status.** Send the call again with backoff, meaning a longer wait between successive attempts.
3. **Check for a 429.** Read the `retry-after` value, wait at least that many seconds, and then repeat the call. If another 429 comes back, back off.

The order matters when one response fits two descriptions. A 503 with `x-should-retry: false` matches step 1, so the client stops. A 503 without the header falls through to step 2 and is repeated.

A 200 from the delete means the project is gone. If the final call ended with anything else, call Get project details with a key that has the `read:compliance_user_data` scope and covers the project's organization. If it returns the project, the project is not deleted yet.